A journal referee reads a manuscript about Cantor sets built from m pieces. Midway through, the author writes "κ₄ = 3d − 1" and continues without comment. The referee wants to know whether that line can be trusted.

This very identity is the example for Pattern 23, "Formula's scope never stated", in `verifier_patterns.md`, a reference file of the math-olympiad plugin in anthropics/claude-plugins-official. According to the file, "κ₄ = 3d − 1" was derived for 2-piece Cantor sets. Applying it to an m-piece set is an error, because the real formula there involves additive energy and can differ by a constant factor.

The pattern has the referee trace the identity to its first appearance and read the assumptions in force there. The 2-piece assumption turns up, and it does not cover the general m-piece set where the author uses the formula.